A data analyst who keeps her scripts in version control is tired of typing the same sequence every time she saves work and sends it for review. She would like short commands for it inside Claude Code.

The official Claude Code plugin commit-commands is meant for Git workflows. A plugin is an installable collection of skills, commands, agents and hooks, and this one provides two commands: `/commit` and `/commit-push-pr`.

The claude-automation-recommender skill, which ships in the claude-code-setup plugin in anthropics/claude-plugins-official, lists "Git commits" as a codebase signal and recommends commit-commands for it. The skill analyzes a codebase without modifying files, so she does the installation herself:

```bash
/plugin install commit-commands
```

After that, `/plugin list` lists her installed plugins, and `/plugin info commit-commands` shows this plugin's details.